**Reference: find, get and list tools in the Upwork plugin for Claude**

Upwork is a plugin in the Claude marketplace on claude.com that connects Claude directly to Upwork. Its tagline reads "Post jobs, hire talent, or find work". Tool names in the plugin follow one pattern: the prefix `upwork__`, then a verb, then the thing the verb applies to. This reference groups the tools whose verb is `find`, `get` or `list`.

*Search.* The verb `find` appears in `upwork__find_freelancers`, `upwork__find_jobs` and `upwork__find_saved_jobs`.

*Dashboards.* There is one for each of three account types: `upwork__get_client_dashboard`, `upwork__get_freelancer_dashboard` and `upwork__get_agency_dashboard`.

*Financials.* Clients and freelancers have separate tools, `upwork__get_client_financials` and `upwork__get_freelancer_financials`.

*Accounts and profiles.* This group holds `upwork__get_account`, `upwork__list_accounts`, `upwork__get_agency` and `upwork__get_profile`. The first two differ in both verb and number: `get` goes with the singular account, and `list` goes with the plural accounts.

*Jobs, invitations and messages.* The lookups here are `upwork__get_job_posting`, `upwork__list_client_invitations` and `upwork__get_messages`.

*Drafts and uploads.* The plugin provides `upwork__get_draft` and `upwork__get_upload_status`.

*Rates and help.* The remaining two lookups are `upwork__get_rate_insights` and `upwork__get_tool_help`.

Some names are easy to confuse. `upwork__get_agency` and `upwork__get_agency_dashboard` are distinct tools, and `upwork__get_job_posting` is a lookup named for a single posting, separate from the search tool `upwork__find_jobs`.